The `02-breakouts/freeform/data` directory belongs to the freeform breakout of Anthropic's Agent SDK workshop, kept in the anthropics/agent-sdk-workshop repository. It ships empty on purpose. Its job is to hold JSON files that participants add themselves, and those files supply the data for whichever tool categories a participant enables. Categories such as `knowledge`, `schedule`, `support` and `ops` each expect files of a particular shape in this directory.